**Someone on my team told me to turn on "ultracode." I've never seen that word. What is it, and where do I find it?**

ultracode is a setting specific to Claude Code, and you reach it through the effort menu. Switching it on does two things. It sets the effort level to xhigh, and it lets Claude decide automatically when to handle your task with a dynamic workflow, meaning a run in which Claude writes orchestration scripts that spread the work over parallel subagents. Keep in mind Anthropic's warning that dynamic workflows can use substantially more tokens than a typical Claude Code session.